Sending `files-api-2025-04-14`, the old beta header of the Claude Files API, changes what comes back about expiry: such requests get a file's expiry time only when one was set. The Files API is out of beta, so Go code that reads the `ExpiresAt` metadata field should call `client.Files` with no beta header, using Claude API Go SDK 1.65.0 or later.

```go
// no beta header; report is an open PDF
temporary, err := client.Files.Upload(ctx, anthropic.FileUploadParams{
    File:             anthropic.File(report, "report.pdf", "application/pdf"),
    ExpiresInSeconds: anthropic.Int(86400),
})
if err != nil {
    log.Fatal(err)
}
fmt.Println(temporary.ExpiresAt)
```